**I'd love for people to summon my Discord bot by typing "hey claude" instead of @mentioning it. The Claude Code plugin can match a phrase like that, and capitalization shouldn't matter, right?**

Right on both counts. The Discord plugin's `access.json` has a `mentionPatterns` key, an array of case-insensitive regular expressions, and a message matching any of them counts as a mention of the bot:

```json
"mentionPatterns": ["^hey claude\\b"]
```

Because matching ignores case, "Hey Claude" at the start of a message qualifies just as "hey claude" does. This matters in channels where `requireMention` is `true`, since there a pattern match triggers the bot the same way a structured `@botname` mention or a reply to one of its recent messages would. The key can also be changed with `/discord:access set mentionPatterns`, followed by the array.